**Q: Which computer use actions touch the keyboard, and can Claude press the same key many times in one call?**

`computer_toolset_20260801` gives Claude three keyboard members, and each one has a `text` parameter.

- `type` enters the string literally at the current keyboard focus.
- `key` presses a key or a `+`-joined combination such as `"Return"`, `"ctrl+s"` or `"alt+Tab"`. Its optional `repeat` runs from 1 to 100 and defaults to 1.
- `hold_key` keeps a key or combination pressed for `duration` seconds, with a ceiling of 300.

Repetition therefore comes from `key`. An input of `{"text": "Tab", "repeat": 4}` means four presses of Tab, and your handler should press once when `repeat` is missing.